A Claude Messages API request goes through whether or not the API manages to compare it with the previous one. If the comparison is still running when the response is produced, the developer sees `cache_miss_reason: null`. If diagnostic information is not available, the developer sees `unavailable`. In neither situation is the request held up or rejected on account of the comparison. This is what best-effort means for cache diagnostics, the opt-in feature that reports where a prompt prefix diverged.